# Code review: parsing generated-file metadata from the Claude Compliance API

The Python function under review receives `meta`, the parsed JSON from `GET /v1/compliance/apps/chats/generated-files/{claude_gen_file_id}`. That endpoint describes a file that the assistant created via tool use.

```python
def summarize(meta):
    suffix = meta["id"].split("_")[-1]
    kb = meta["size_bytes"] / 1024
    kind = meta["mime_type"].split("/")[0]
    return f'{suffix} {kb} KB {kind} only in chat {meta["claude_chat_id"]}'
```

**Splitting the id.** A generated-file id should be handled as an opaque string. An example value such as `claude_gen_file_abc123` is no reason to cut it apart. Keep it whole, since the metadata endpoint accepts each id as the chat messages endpoint lists it in `chat_messages[].generated_files[].id`.

**Null handling.** Of the seven response fields, `id` and `filename` are always strings, while `claude_chat_id`, `created_at`, `md5`, `mime_type` and `size_bytes` can be null. The stored file's byte count (`size_bytes`, a number) and its MIME type (`mime_type`) are given when available, so the division and the second `split` both fail on a null. The date-time field `created_at`, the file's creation timestamp, would need the same guard.

**The words "only in chat".** The `claude_chat_id` field names the chat that the file belongs to, but when several chats use the file it names just one of them. It is null when no chat is recorded.

A corrected version:

```python
def summarize(meta):
    size = meta["size_bytes"]
    size_text = "unknown size" if size is None else f"{size} bytes"
    kind = meta["mime_type"] or "unknown type"
    chat = meta["claude_chat_id"] or "no chat recorded"
    return f'{meta["id"]} {meta["filename"]} {size_text} {kind} ({chat})'
```